**Q: Someone told me to run `/simplify` after finishing a feature in Claude Code. Do I have to install a plugin for that, and does it only give suggestions?**

No on both counts. `/simplify` is a bundled skill, one that ships with every Claude Code install. A skill is a packaged set of instructions and helper files that teaches Claude a specific workflow, and you invoke it with / like a built-in command.

When you run it, `/simplify` reviews your recently changed files for three kinds of issue: reuse, quality and efficiency. It doesn't stop at reporting them. After the review it applies fixes, so expect your files to be edited, and note that its scope is the recently changed files.